**Decision guide: shaping new code in the Anthropic C# SDK**

The style notes in CLAUDE.md, the contributor guide of the anthropics/anthropic-sdk-csharp repository, settle several recurring design choices.

**Should the type be sealed?** Yes, unless it is designed for inheritance.

**Should it be public?** Only if that is deliberate; the default is `internal`. The `Anthropic`, `Anthropic.Bedrock` and `Anthropic.Mcp` projects grant the test project `InternalsVisibleTo`, and the grant can be added to another project when needed.

**An existing public method needs a different signature.** Changing it is a breaking change, even where the `detect-breaking-changes` check cannot see it. An added overload usually is not breaking.

**The compiler is in the way.** Type safety comes first. The null-forgiving `!`, casts around the compiler, `object` or reflection, and raw JSON manipulation where typed models exist are occasionally necessary, but they usually indicate that something should be restructured. One remedy is to pattern-match once and pass the validated value on.

**A collection is meant to be fixed.** A read-only interface is not enough, since a mutable collection behind it can be cast back. Wrap it in `ReadOnlyDictionary`, as `SseAggregator` does, or use the frozen collections that the models use.

**Something similar already exists.** Follow its shape:

- An aggregator gets a `CollectAsync` extension, on the pattern of `SseAggregatorExtensions`.
- A passthrough for Microsoft.Extensions.AI (MEAI) uses `AdditionalProperties[nameof(Tool.X)]`.
- A per-content option uses an `anthropic:`-prefixed key, like `WithCacheControl`.
- An MEAI value goes through `AIJsonUtilities.DefaultOptions.GetTypeInfo(...)`, not reflection-based serialization.

The guide notes that "How do we already do this elsewhere?" is usually the first review question.